**I reuse one request builder for both the Messages API and token counting. Is leaving `compaction` in the count request harmless?**

Usually it is. The token counting endpoint ignores the `compaction` parameter that triggers on-demand compaction (beta, `compact-2026-09-04`), so the parameter has no effect on the count.

One case breaks that pattern, and it involves async tools, whose `tool_result` blocks can carry `status: "running"`. If `messages` contain such a block and the token counting request sets `compaction`, you get the same 400 error a real compaction request would get. Since the endpoint otherwise disregards the parameter, having your builder omit `compaction` from count requests loses you nothing.